`stream.get_final_message()` in the Anthropic Python SDK collects the events of a Claude Messages API stream into the complete `Message`, so the caller handles no events. It is called inside the `with` block opened by `client.messages.stream()`. Afterward, the code loops over `message.content` and reads `block.text` from blocks whose type is `"text"`. Here it serves a large-output request to `claude-opus-5-6`:

```python
client = anthropic.Anthropic()

with client.messages.stream(
    max_tokens=128000,
    messages=[{"role": "user", "content": "Write a detailed analysis..."}],
    model="claude-opus-5-6",
) as stream:
    message = stream.get_final_message()

for block in message.content:
    if block.type == "text":
        print(block.text)
```